Domain operations that customers once carried out in a management screen can, GMO Pepabo says, be finished within an AI workflow instead. A remote MCP server provides the link, and the company describes it as a way to securely integrate its domain registration service with external AI applications. The Claude marketplace plugin that uses this connection is MuuMuu Domain, named after GMO Pepabo's Muumuu Domain service.